**Q: We run an orchestrator with several specialists and are weighing the subagent-as-tool pattern from single-agent-loop-kit. What runtime costs survive the change?**

Step 4 of the skill in Anthropic's single-agent-loop-kit lists three per-call costs that remain after a handoff is replaced with a tool call:

- **Lost detail.** Each call still hands back a summary, and summaries lose detail.
- **Latency.** Each call is a nested model loop, which adds latency.
- **Size.** The structured result is usually larger than the summary it replaces, and the main agent reads all of it.

That structured result follows `templates/subagent_response.schema.json` and holds the conclusion, the data it was based on, the actions taken, and confidence or caveats. The skill says to write these costs in `PLAN.md` so they are revisited.